**Q: Exact block order, please: what's in context for the tool result turn versus the following user turn on Claude Haiku 4.5 with thinking?**

Claude Haiku 4.5 strips previous thinking blocks, so the two inputs look like this:

- **Turn 2 (tool result):** tools, user message, thinking, text response, tool use, tool result.
- **Turn 3 (new user message):** tools, user message, text response, tool use, tool result, second text response, new user message.

The thinking block is the only item that leaves between them, and the Claude API removes it for you if you pass it back. This layout also applies to earlier Haiku models, Opus models before Claude Opus 4.5 and Sonnet models before Claude Sonnet 4.6. Models that keep previous thinking, such as Claude Haiku 5.5, retain the block in turn 3 unless thinking block clearing removes it.